**My PayPal integration is misbehaving and I honestly can't tell whether it's my code or my environment. Can the PayPal plugin for Claude look things over for me?**

Run the plugin's `/doctor` command. In the PayPal plugin for Claude, `/doctor` diagnoses PayPal integration issues by scanning three things: your codebase, your environment and your API usage patterns. It then offers targeted fixes.

Code and environment are both within the scan, so the command suits a case where the origin of the problem is unknown. It is one of five slash commands in the plugin, which is listed in the Claude plugin marketplace on claude.com.